**Q: Claude API prompt cache pricing: are writes free?**

No. Writing a prompt prefix to the Claude API's cache costs more than ordinary input, and the premium depends on how long the prefix is stored:

- A five-minute cache costs 1.25× the normal input rate.
- A one-hour cache costs 2× the normal input rate.

The saving comes afterward. Later calls that read those cached tokens pay only a fraction of the input rate, provided the prefix hasn't changed. That fraction differs by model, so don't budget with one figure for all of them. It was 0.1× on the models used in the Claude Cookbook's cost optimization guide (August 9, 2026), and it is lower on some newer models.